Ravi inherited a ticket that reads "generate a link for this person's record in Anthropic's API." His predecessor left a half-finished raw HTTP helper, and Ravi can't find a matching method among the create, update and delete calls for those records.

The method is one level deeper. In the Anthropic TypeScript SDK, action URLs are a sub-resource of user profiles, reached at `client.userProfiles.actionURLs`. Its `create` method takes the user profile's ID first and a parameters object second, sends POST /v1/user_profiles/{user_profile_id}/action_urls, and returns a `UserProfileActionURL`.

```ts
client.userProfiles.actionURLs.create(userProfileID, { ...params })
// POST /v1/user_profiles/{user_profile_id}/action_urls -> UserProfileActionURL
```

Capitalization matters here: the TypeScript property is `actionURLs`, with URL in capitals, and the path segment is `action_urls`. It is distinct from `client.userProfiles.create`, which returns a `UserProfile`.